Zoom's SDK version policy, as described in the SDK Upgrade Guide of the partner-built Zoom plugin (Anthropic's knowledge-work-plugins repository), sorts releases into three kinds. Major versions may contain breaking changes. Minor versions bring new features and remain backward compatible. Patch versions contain bug fixes. The guide covers upgrades of both the Zoom Meeting SDK and the Zoom Video SDK, and notes that Zoom releases SDK updates regularly.